**Q: Same tool called eight times in one Claude API response. How do results get matched to calls?**

By ID. Every `tool_use` block, which is Claude's request to run a tool, carries its own unique ID starting with `toolu_`, even when the tool name repeats. In the Claude Cookbook's Programmatic Tool Calling tutorial (November 24, 2025, `claude-sonnet-4-6`), the baseline run's `get_expenses` call for ENG001 had ID `toolu_01Wu8LLTT2sKTTqpVwGT65Lj`, while the call for ENG002 had `toolu_01KzjQ5mQJa9ocWjCGzYkD9F`. Your application copies the ID into the `tool_use_id` of a `tool_result` block. In Python, for each tool-use `block` and its `result`:

```python
tool_results.append({
    "type": "tool_result",
    "tool_use_id": block.id,
    "content": str(result),
})
```

The tutorial appends the assistant's response to `messages` first, then sends all collected results together in a single user message.